**MeisterTask MCP server: project planning and search**

The MeisterTask MCP server, which links a MeisterTask workspace to an AI assistant, supports project planning and search once it is authorized. According to the MeisterTask listing in the Claude marketplace, the assistant can take a brief or a goal and structure a project from it, creating sections and tasks "in seconds." The listing also says the assistant can search across tasks, projects, and notes and pull the right context into any conversation.